To check whether spans from the Claude API are reaching an OpenTelemetry collector, look at the latest delivery results stored on the telemetry destination, a beta organization resource. The fields `last_success_at`, `last_error_at` and `last_error` report those results. They are nested in the `BetaTelemetryDestination` object under `delivery_health`, in its `traces` member, and changes to them don't alter the destination's `updated_at`.